When a self-hosted Claude Managed Agents server stops finding vault credential secrets that it stored in a secret manager, check whether someone edited its `secret_store` settings. Three kinds of edit cause this: deleting the whole block, aiming `address` at a different HashiCorp Vault, and giving a new value to `type`, `prefix`, `region`, `project`, `vault_url`, or the optional HashiCorp Vault keys `mount` and `namespace`. The sole fix is to put the previous values back, so settle on these settings at the start.